`built_in_browser_data_import_enabled` is the name under which the Compliance API records changes to the **Import cookies from other browsers** setting. That setting allows or blocks cookie import for Claude's built-in browser on Team and Enterprise plans. The changes are recorded if the organization has the Compliance API turned on. They don't appear as their own event in the audit log export.